Sending each Claude API request from Ruby just once, with no automatic second try, means changing a default. The Anthropic Ruby SDK normally allows two retries after the first attempt, for a total of up to three. The setting behind that count is `max_retries`, and zero disables retrying for everything the client sends:

```ruby
anthropic = Anthropic::Client.new(max_retries: 0)
```

When only one request needs a different count, leave the client alone and add an argument such as `request_options: {max_retries: 5}` to that `anthropic.messages.create(...)` call.